A regional newspaper group runs one Claude Platform workspace per publication, each with its own spending ceiling, plus a ceiling for the whole organization. When a headline tool goes dark, the on-call developer must know whether to call one editor or the finance lead.

Both cases return HTTP 400 with error type `invalid_request_error`, so the opening words of the message are what separate them:

```text
You have reached your specified API usage limits
You have reached your specified workspace API usage limits
```

The first opening marks a spend limit that the organization set, and the second, with the word `workspace`, marks a workspace limit. Each message also states when access resumes, and raising or removing the limit restores access sooner. Claude Code requests over the Claude Code workspace's limit can instead get a 429 with a `retry-after` header.